Output that doesn't match your schema needs handling on Claude Opus 5.6 if you use structured outputs or strict tools. Nonstandard keywords, `nullable` for example, should come out of output schemas and strict tools. Both tasks apply from Claude Opus 5.5, 5, 4.8, 4.7, 4.6, 4.5, 4.1, Claude Sonnet 5.5, or Claude Sonnet 5. Messages API code for Claude Opus 4.5 or 4.1 also swaps `output_format` for `output_config.format` (Ruby: `output_config.format_`; Java, PHP: `outputConfig.format`; C#, Go: `OutputConfig.Format`).